**Briefing: the Morningstar connector in the Claude marketplace**

Morningstar has a connector listed in the Claude marketplace, at claude.com/marketplace/plugins/morningstar-connector. The listing carries the tagline "Up-to-date investment and market insights" and has an "Add to Claude" link, which is how the page offers the connector for use with Claude.

*Stated purpose.* The listing says the connector "makes it simple to power your AI apps and tools with Morningstar's trusted content." That sentence is the listing's own description of the product. It presents Morningstar's content as something that feeds AI applications and tools.

*Content covered.* According to the listing, the connector gives access to a growing library of AI-ready capabilities. Three kinds of material are named as part of that library:

- global analyst research
- market analysis
- key investment data

The listing introduces these three with the word "including," so they are examples from the library, and it describes the library as growing.

*Tools.* The connector provides six named tools. Each identifier begins with `morningstar-` and ends with `-tool`:

1. `morningstar-id-lookup-tool`
2. `morningstar-data-tool`
3. `morningstar-analyst-research-tool`
4. `morningstar-articles-tool`
5. `morningstar-screener-tool`
6. `morningstar-fund-holdings-tool`

With the shared prefix and suffix removed, the six names read id-lookup, data, analyst-research, articles, screener and fund-holdings, in the order that the Morningstar listing gives them.